# Decision Guide: Visibility, Recording Permission and Latency for a Zoom Transcription Bot

A team planning to transcribe Zoom meetings automatically faces three early choices. The answers below come from the Linux transcription bot guide in the partner-built Zoom plugin, published in the GitHub repository anthropics/knowledge-work-plugins.

**Should the bot appear in the meeting?**
A transcription bot built on the Zoom Meeting SDK for Linux joins as a visible participant, captures raw audio and passes it to a transcription service such as AssemblyAI or Whisper. When the goal is an invisible bot, the guide points to Real-time Media Streams (RTMS) as the alternative.

**How will a Meeting SDK bot get permission to record raw audio?**
If permission is missing, `CanStartRawRecording()` returns `SDKERR_NO_PERMISSION`. The guide lists three routes and joins them with "or", so a team needs only one:

| Route | What it involves |
|---|---|
| Role | The bot is host or co-host of the meeting. |
| Token | The bot uses a recording token from the Zoom REST API, through the meetingLocalRecordingJoinToken operation. |
| Manual grant | The host gives the bot recording permission by hand. |

**When should audio reach the transcription service?**
The guide describes the bot as serving either real-time or post-meeting transcription. For the best transcription latency, its recommendation is to stream the audio in real time. In its example code, the audio delegate does this by forwarding each mixed-audio buffer from `onMixedAudioRawDataReceived`:

```cpp
transcription_client.send_audio(buffer, buffer_len, sample_rate, channels);
```